Halfway through a night of observing, an astronomy planner on Claude Fable 5.1 needs a shorter history, but Claude's recent reasoning about target order should survive. The developer was about to write a summarizer.

The Claude API should write the summary instead. Models with preserved thinking check earlier thinking blocks against the conversation behind them. That prefix check accepts a summary the API wrote and fails after one your code wrote. On-demand compaction is in beta: send the `compact-2026-09-04` header and `compaction={"type": "summarize"}` with the older messages, then place the returned compaction block ahead of the turns you kept.

Three conditions must also hold. Every compaction since the thinking was produced runs on a model with preserved thinking. The kept turns directly follow the summarized messages, unchanged. `system` and `tools` stay the same, apart from unreferenced `defer_loading: true` tools.